The automatic cache breakpoint in a multi-turn Claude conversation advances with each request. With a top-level `cache_control` field set in the Messages API, it lands on the last cacheable block every time. Request 1, ending at User(2), writes everything to the cache. Request 2 reads the system prompt through User(2) from the cache and writes Asst(2) plus User(3). Request 3 reads through User(3) and writes Asst(3) plus User(4). The application never has to relocate a marker. Amazon Bedrock (`bedrock-runtime`) does not offer this mode.